`_20260209` web search and web fetch, in the Claude API, start with a different `allowed_callers` default than their predecessors. That field says how a tool may be called. Earlier versions default to `["direct"]`, where Claude calls the tool itself, while the `_20260209` versions default to the code execution caller alone. A model that doesn't support programmatic tool calling therefore needs the override below, and leaving it out produces a validation error that says to set it.

```json
{
  "type": "web_search_20260209",
  "name": "web_search",
  "allowed_callers": ["direct"]
}
```